**How an MCP security topic reaches its owner**

A security topic about the Model Context Protocol (MCP) that is posted on GitHub or Discord may belong to any of several groups: the SDK maintainers, the Tool Annotations IG, the Registry WG, the Transports WG or the Auth IG (IG stands for Interest Group, WG for Working Group). Receiving such topics and passing them to the right owner is the triage and routing work of the MCP Security Interest Group.